**Q: What does scan-plugins do with a really big plugin, and does splitting it up cost anything in coverage?**

When a plugin has more than 1.5 MB of text, the scan-plugins action (anthropics/claude-plugins-community) sends it to Claude in up to 40 parts of at most 1 MB each. Every file is in at least one part. The list of files, along with the manifests, hooks and MCP configuration at their usual paths, is included in all of the parts. The plugin passes only if every part passes. Splitting does have a cost: each part is judged by itself, so a problem that shows only in two files placed in different parts can be missed.